**What the import wizard covers that the automatic copy doesn't**

The import wizard in Claude Desktop on third-party (3P) is the tool for bringing over your claude.ai conversations and projects. It also handles any local sessions that the automatic copy left out. The automatic copy is a separate mechanism: it takes chats, tasks, and Code sessions that the app stored on this computer under an earlier third-party configuration. An administrator turns the wizard on by setting `claudeAiImport` with `enabled` set to `true`; it is off by default.